**Finding a session's status, environment and usage**

A Managed Agents session's status, environment, vaults and usage all sit at the top level of one object. In the example, `status` is `"idle"`, `environment_id` starts with `env_`, `vault_ids` holds a `vlt_` ID and `id` starts with `sesn_`. Timestamps are in `created_at`, `updated_at` and `archived_at`. Alongside them are `title`, `metadata`, `agent`, `async_tools`, `budget`, `resources`, `outcome_evaluations`, `stats`, `usage` and `deployment_id`. This object, marked `type: "session"`, is the example 200 response of the Claude API's beta Get Session endpoint.